A key that may be missing from Claude's moderation JSON is read differently from the verdict in Anthropic's Python examples. The binary function `moderate_message` indexes its verdict as `assessment["violation"]`, and the graded function `assess_risk_level` indexes its own as `assessment["risk_level"]`. The written reason is optional: it is requested only for a violation or for a risk level above 0. Both functions therefore fetch it with the call shown here:

```python
assessment = json.loads(text_block.text)
explanation = assessment.get("explanation")
```